An agent audits a large website for broken links. Its history holds two sorts of old material: bulky crawler output from pages already checked, and a long discussion with the site owner about which sections matter most.

The Claude API treats these with different features. Context editing clears old tool results or old thinking blocks by rule, without summarizing them. That suits the crawler output if nothing in it is needed again. Compaction replaces older turns with a summary that Claude writes on the server, which suits the discussion, since its gist should carry forward.

The deciding question is whether the old content should be condensed or simply removed. For a summary, start with compaction on demand, which is in beta and uses the `compact-2026-09-04` header with the top-level `compaction` parameter. For rule-based removal of stale tool results, use context editing.